Thandiwe Rao maintains her company's internal Claude Code plugins. A handful of volunteers want new versions early, while everyone else should get only versions that have been tried out.

Claude Code supports this through release channels built on marketplaces, the catalogs from which it fetches plugins. She hosts two marketplaces that carry the same plugins at different refs, then assigns each user group its own marketplace through that group's managed settings. The stable group receives:

```json
{
  "extraKnownMarketplaces": {
    "stable-tools": {
      "source": { "source": "github", "repo": "your-org/stable-tools" },
      "autoUpdate": true
    }
  }
}
```

The volunteers receive an identical setting that names the second marketplace, `latest-tools`. She can deliver these per-group settings as a separate managed file or MDM profile, as Claude apps gateway policies, or, on an Enterprise plan, as server-managed configurations.